**Q: I assumed every Google Cloud model ID for Claude puts an `@` before the date. A teammate's config for Claude Haiku 4.5 uses a hyphen there. Is theirs a typo?**

Not necessarily. Claude Haiku 4.5 is available through two Google Cloud offerings, and each has its own ID:

- Claude Models on Google Cloud (Google managed): `claude-haiku-4-5@20251001`
- Claude Models on Google Cloud (Anthropic managed): `claude-haiku-4-5-20251001`

The two strings differ in a single character, the separator before `20251001`. The `@` form belongs to the Google managed offering. The hyphen form belongs to the Anthropic managed offering and matches the model ID used on the Claude API. Your teammate's config is correct if it targets the Anthropic managed offering.